**`CLAUDE_CODE_PROJECT_DIR_NAME`**

`CLAUDE_CODE_PROJECT_DIR_NAME` picks the name of the directory under `projects/` where Claude Code keeps a session's transcripts and auto memory. Normally that name is derived from the working directory path, and this variable replaces it. Two restrictions apply. The variable is ignored unless `CLAUDE_CONFIG_DIR` is also set, and it is read only from the environment in which you start `claude`, never from the `env` block of a settings file. It requires Claude Code v2.1.234 or later.